Grace manages software for a veterinary clinic group. She is following a colleague's notes to connect the group's scheduling tool server to Claude, but her screen has no place to type the server's URL. She has reloaded the page twice.

In Claude Tag, an admin enters the URL of an unlisted MCP server through the **Add custom connector…** option. It comes after selecting **Custom connector** and setting **Credential type** to **MCP Connector**. An admin who doesn't see **Add custom connector…** needs to ask an Owner to add the server for the organization.

Grace sends the URL to an Owner. Afterward she returns to **Organization settings > Claude Tag**, opens the **Claude's connectors** tab, and clicks **Add**. A server the organization has already added on claude.ai appears in the list with a **Custom** badge, and she selects it.